**Overnight refactors with agents: how are those set up?**

Anthropic's guide "The AI investment firm" says code refactors can run overnight as fleets of agents. Two limits apply to each agent in the fleet: it works in an isolated workspace, and it has a budget cap. The guide raises this while describing how investment firms modernize legacy systems, a process that begins with Claude mapping the old system and pulling out its business rules, and in which the firm runs old and new versions side by side to confirm the outputs match.